Some users of Claude Desktop on third-party (3P) on Windows need task output to end up in a network folder managed by Offline Files, such as a redirected Documents folder. Attaching that folder risks file loss, because a rename or save run as a shell command can delete the file from the computer and the server. These users should copy finished results over themselves and let the agent do its work in a folder on the `C:` drive.